Trying out an experimental skill that lives on a feature branch requires the session to check out that branch. Left unspecified, Claude Managed Agents (beta) falls back to the default branch, and a skill found only on the feature branch is absent from the scan of `.claude/skills`. A specific commit can be named instead of a branch. Either choice goes in `checkout` on the `github_repository` resource that mounts the GitHub repository on a cloud sandbox session, and the skills reflect what was checked out as the session started.